**Worked example: a first rollout of risk detection**

A team wants to run self-hosted Claude Managed Agents with risk detection, which checks agents' recent sessions and reports risks. It has three agents: a support agent, a reporting agent, and a test agent.

**Access.** Self-hosted Claude Managed Agents is available on request, so the team lead contacts the Anthropic account team. A colleague who belongs to a Claude Console organization that already has access takes the other route: she signs in to the Claude Console and switches to that organization.

**Enabling.** Once the server meets the prerequisites, an administrator selects **Risk detection** in the server's console and clicks **Turn on risk detection**. He unchecks the test agent, which the team wants left out, and clicks **Turn on for all agents**.

**Cost.** That click launches the first check with no delay. Content from recent sessions goes to the team's inference provider, and the team is billed for the calls.

**Adjusting coverage.** A week later the team decides that the test agent should be reviewed as well. The administrator clicks **More actions** (⋯), then **Select agents**, and updates the selection.

**Stopping.** Later the team decides to halt the checks. Clicking **More actions** and then **Turn off risk detection** does that from the console. Disabling the feature on the server as well would take `serve: false` under `risk_detection` in the settings file, with the change applied, after any paused agents that should run again are resumed.